The beta namespace of the Claude SDK is the only place where the client-side fallback middleware acts. This beta Claude Platform middleware retries refused requests on models the developer lists, and it needs the request to go through the beta Messages method, such as:

```
client.beta.messages.create
```

A call made outside the beta namespace passes through the middleware untouched, so a refusal on that call is not retried.